**Sizing `max_tokens` when thinking is hidden**

`max_tokens` limits the tokens in a Claude Opus 5.6 turn, and the count includes thinking whether or not the Claude API returns that thinking to the caller. A value chosen by looking only at the visible reply can therefore be too small, and a long turn can be cut off. For agentic coding, the recommended value is 128,000, paired with streaming the response. Java and PHP call the setting `maxTokens`; C# and Go call it `MaxTokens`.